A real shell for a self-hosted managed-agent session calls for the Containers, Vercel, Modal or Daytona variant in anthropics/claude-quickstarts, according to the README of the Cloudflare Worker demo. That Worker demo cannot provide one, since its `bash` tool is a stub that answers "not available". File operations still work there: a `Map<string, string>` stored in the Durable Object backs the `read`, `write`, `edit`, `glob` and `grep` tools.